**Q: If my mod skips the Bash tool and starts a process with the model's command, sec-default still catches it, even with different capitalization. Correct?**

Yes, within a best-effort check. Claude Code's sec-default mod, which keeps a person's mod from running the model's call before it is allowed, matches a process whose argv (argument list) is the remembered command or ends in it. It also matches a process that hands a remembered command or text whole, in argv or stdin, to a shell, an interpreter or a wrapper on one short list, kept in `hooks/early-run/process-repeats.ts`. Wrappers off that list are a known limit. Letter case folds in a text that is run, so capitalization doesn't avoid a match. What an allow clears, by contrast, is exact.